**Three misconceptions about Claude Platform tools, corrected**

*Misconception 1: "Tool search is a specialized kind of web search."*

The two Claude API tools point at different objects. The tool search tool is about tools: it discovers them and loads them on demand. The web search tool is about the web: it searches there and cites the results. A developer who wants Claude to find recent articles on heat pumps gains nothing from tool search. A developer who wants Claude to locate and load the right tool when a task calls for it should pick tool search, since web search does not do that job.

*Misconception 2: "The code execution tool is a Python calculator."*

That description is too narrow on two counts. First, the tool runs Bash as well as Python, and code in both languages executes in a sandboxed container. Second, arithmetic is a small part of what running code makes possible. The tool supports data analysis, the generation of files, and iteration on a solution. In a heat pump study, those three could mean comparing efficiency figures across products, writing the comparison out as a file, and reworking the script after the first run exposes a unit mismatch.

*Misconception 3: "My application has to run the search and send back the results."*

Web search is a server tool, which means that the API executes it. The call shows up in the response as a `server_tool_use` block with an `id` that starts with `srvtoolu_`, and a `web_search_tool_result` block follows it in the same assistant turn. No `tool_result` is needed from the application for that call. The timing has one exception: if Claude also calls a client tool in that turn, the search runs once the client's `tool_result` blocks are returned in the next request.